# Which Claude Desktop version changes what for design systems on 3P

A design system gives Claude a brand's colors, type, logos, and rules for designs and slide decks in Claude Desktop on third-party (3P). The feature requires version 5.11492.0 or later, and several of its details depend on the installed version.

## 6.6395.0: more places to host a marketplace

An organization that doesn't use Git can make its plugin marketplace a file on a web server, served from its inference gateway or bootstrap server. In 6.6395.0 or later, a different web server also works, provided that the marketplace's entry sets `manifestSha256` and marketplace.json sets `sha256` for the plugin's archive.

## 20.10192.0: more files, and edits by Claude

A design system added from a folder can have up to 4,080 files and 256 MB; in earlier versions the file limit is 1,024. Files over 20 MB are skipped, and where `allowedWorkspaceFolders` is set, the folder must be inside an allowed folder.

From this version, a user can ask Claude to change a design system that they added on the computer. The request works in a chat, a task, or a Code session that runs on that computer. The edits go to Claude Desktop's own copy, so choosing the original folder again through **Update** overwrites them.

In **Manual** mode, Claude asks before the task's first save to the design system, while in a chat it saves without asking. A design system added before 20.10192.0 is treated differently: Claude asks before every save, even in a chat.

## 20.24353.0: a prompt for later saves

Beyond the first-save prompt in **Manual** mode, Claude also asks each later time that it saves files to the design system, until the user chooses **Allow for this task**.